**Q: I've been told Claude can change both the rows and the columns of a sheet through the Smartsheet connector. Is that right?**

That's correct. The Smartsheet connector for Claude has three tools for editing rows and four for managing columns.

Rows:
```
add_rows
update_rows
delete_rows
```

Columns:
```
get_columns
add_columns
update_column
delete_column
```

Watch the spelling when you refer to them. All three row tools use the plural "rows". The column tools are mixed: `get_columns` and `add_columns` are plural, whereas `update_column` and `delete_column` are singular. Adding, updating and deleting are available for both rows and columns.